Suppose a script calls the Claude Compliance API with an Admin API key. The actor type for that call is the one that a Compliance Access Key would also produce, and the one used for Claude API requests made with a customer-issued key: `api_actor`, carrying `api_key_id`, `ip_address` and `user_agent`. Suppose instead that an organization admin uses the Admin API key to manage workspaces, invites, users or API keys. The Activity Feed then reports `admin_api_key_id`, `ip_address` and `user_agent` under the type `admin_api_key_actor`.